The background compaction procedure on the Claude API (beta, select models) has four steps for summarizing a conversation that keeps running:

1. Send the compaction request with the current history and record its message count.
2. Continue the conversation on the full history, appending each new turn.
3. When the response has `stop_reason` `"compaction"`, remove exactly the messages that were sent from the front of the history and insert the returned message there. Turns added since step 1 remain after it.
4. Use the swapped history on the first request after the block arrives.